**Q: Is the description on a custom Claude skill just a label for humans browsing the list? I was going to write "misc helper" and move on.**

It does much more than label the skill. Claude uses the description to decide when to invoke the skill, so it needs to be clear and specific about when the skill applies. "Misc helper" tells Claude nothing about that.

The description is a required metadata field in skill.md, limited to 1,024 characters, and should state both what the skill does and when to use it. A good example:

```
description: Apply Acme Corp brand guidelines to presentations and documents, including official colors, fonts, and logo usage.
```

If Claude isn't using your skill when expected, this is the field to revise.